# Code review: dashboard queries for the Claude Code self-hosted orchestrator

A teammate proposed these PromQL expressions for a Claude Code self-hosted environment (public beta on Team and Enterprise plans) that runs three instances of the orchestrator, the process that starts runners as sessions queue.

```
sum(claude_code_self_hosted_orchestrator_pool_active_sessions)

max(claude_code_self_hosted_orchestrator_sessions_given_up_total)

sum(claude_code_self_hosted_orchestrator_spawn_hooks_total{result="ok"})
  - sum(claude_code_self_hosted_runner_sessions_started_total)

claude_code_self_hosted_orchestrator_last_poll_age_seconds > 60
```

**Query 1: change `sum` to `max`.** `pool_active_sessions` is the number of sessions assigned to an alive runner across the whole environment, and all instances report an identical value. Three instances summed would triple it. `pool_pending_sessions`, the total waiting on a runner, needs `max` for the same reason.

**Query 2: change `max` to `sum`.** `sessions_given_up_total{cause}` is meant to be added across instances. It records each time Anthropic gave up starting a runner for a session, with a cause of `lease_expiry`, `retries_exhausted`, or `hook_declined`, and it needs Claude Code v2.1.328 or later.

**Query 3: remove it.** `spawn_hooks_total{result}` counts invocations of the `spawn-runner` hook, with results `ok`, `retryable`, and `non_retryable`. The runner's `sessions_started_total` counts session child processes. Capacity above one, warm pools, and runners spawned again for the same session each pull the numbers apart, so the difference doesn't measure lost sessions.

**Query 4: raise the threshold and add a companion.** Sixty seconds suits the runner's metric. The orchestrator's poll loop waits on hook execution, so use `--hook-timeout` plus a margin, about 90 seconds at defaults. This gauge also resets on failed attempts, whereas the runner's resets only on success, so it needs `connected` beside it.

The revised set:

```
max(claude_code_self_hosted_orchestrator_pool_active_sessions)

sum by (cause) (claude_code_self_hosted_orchestrator_sessions_given_up_total)

claude_code_self_hosted_orchestrator_last_poll_age_seconds > 90

claude_code_self_hosted_orchestrator_connected == 0
```